`gateway_jwt.ttl_secs` is an NVIDIA OpenShell gateway setting that Anthropic's claude-quickstarts openshell-policy project leaves unset. On OpenShell 0.0.116, with it set, a sandbox older than the TTL lost its supervisor-to-gateway channel with `ExpiredSignature`, because nothing renewed the token. Log and denial flushes stopped, policy refresh stopped, and `sandbox exec` failed. The project's ISSUES.md lists this as not yet re-checked on 0.1.2 and notes that long-lived sandboxes are the kind that would hit it.